About twice the hours go to a law student's weak subjects compared with their strong ones. Each scheduled day names the subject, the study method and the duration, with room left open for whatever else is in the student's life. These are the weighting and scheduling rules that Anthropic's claude-for-legal `/law-student:study-plan` skill applies in normal mode, its setting for exams at least four weeks out.